**Handling a 409 or 503 when creating a Plugin**

An HTTP 503 from Create Plugin in the Claude Enterprise Plugins API can mean the Plugin was stored without yet being usable in claude.ai. Repeating the create would fail on the name, so the fix is to add a version to the stored Plugin. That case carries `registration_pending` in `error.details.error_code`. An HTTP 409 from `POST /v1/organizations/plugins` signals a naming conflict: `plugin_name_taken` for a Plugin name already used in the marketplace, or `skill_name_taken` when a skill bound for the library marketplace matches an unlisted organization skill.